When an admin API key is deleted, the Claude Compliance API keeps a record of the event in its activity feed at `GET /v1/compliance/activities`. The record tells you which key is gone by giving its tagged ID in `admin_api_key_id`, a field name that the creation and update activities for admin API keys also use. In the response's `data` array, such a record has the `type` value `admin_api_key_deleted`.